**System prompt instructions for multiple execution environments**

System prompt instructions are the recommended way to keep a model such as `claude-opus-5-6` from confusing the Claude API's code execution tool, which runs in Anthropic's sandbox, with client-side execution tools, which run in the developer's environment. The instructions cover shared state, the purpose of each tool, and how results move between them.

```text
When multiple code execution environments are available, be aware that:
- Variables, files, and state do NOT persist between different execution environments
- Use the code_execution tool for general-purpose computation in Anthropic's sandboxed environment
- Use client-provided execution tools (e.g., bash) when you need access to the user's local system, files, or data
- If you need to pass results between environments, explicitly include outputs in subsequent tool calls rather than assuming shared state
```